An OAuth assertion grant IdP connection is where one federation product accepts Identity Assertion JWT Authorization Grants (ID-JAGs), while an SP connection is where it issues them by token exchange. Together the two connections cover the issuing and accepting sides of MCP Enterprise-Managed Authorization, both with Available status. The version requirement is 13.1 or newer, and the product is PingFederate from Ping Identity.